A university's IT group curates a plugin collection for Claude Enterprise in which one entry points to code hosted on GitLab. Their pre-import check gives that plugin a warning that nobody can fix by editing it.

The check is marketplace validation in the Plugins API (Claude Enterprise only), run through `validate_repository` or `validate_archive` under `/v1/organizations/plugin_marketplaces/`. Validation does not fetch plugin sources from hosts other than GitHub. A plugin with such a source normally receives the warning `marketplace_validate_source_not_checked` in the report's `plugin_warnings`.

The code means the source went unexamined. The check happens later, when the marketplace actually synchronizes. Because warnings don't turn `valid` to `false`, the report can say `valid: true` with that source still unchecked. After connecting the marketplace in claude.ai, the group can read its `sync_status` for the outcome of the synchronization.